When a client signs, a catering assistant on `claude-mythos-5-1` switches from menu brainstorming to order handling, with a new system prompt and supplier tools. The chat was already summarized, with a few recent turns left intact.

After compaction on the Claude API (beta, header `compact-2026-09-04`), a later request can use another `system`, `tools`, or model that supports on-demand compaction, and the API still accepts the block. The change can, however, invalidate thinking blocks in the kept turns that follow the block, because preserved thinking checks them against their original conversation.

The developer has two safer routes. For a full swap, compact the whole conversation first so no turns are kept, then change `system` or `tools` on the next request. For an added instruction or a change in available tools, leave both fields alone and append the change to `messages`.